With his AWS keys replaced by placeholders in Claude Code's sandbox, Dmitri can run an identity check successfully, but his infrastructure script fails on its next call to the same token service.

This limit is deliberate. For AWS STS and IAM, Claude Code's sandbox proxy re-signs only `GetCallerIdentity` calls unless the access key ID entry's `injectHosts` list has the host's exact name. Other calls can return credentials the sandbox can't mask, so Dmitri should accept that exposure before opening the host. To proceed, he edits the entry in `sandbox.credentials.envVars`:

```json
{
  "name": "AWS_ACCESS_KEY_ID",
  "mode": "mask",
  "injectHosts": ["sts.us-east-1.amazonaws.com", "s3.us-east-1.amazonaws.com"]
}
```

Setting the list replaces the default, so the key's other hosts must be kept in it, which is why his storage host appears too. Both hosts also need to be allowed by `sandbox.network.allowedDomains`.